**A mistake that watching the rollout catches too late**

Watching a Kubernetes rollout won't protect a Claude Enterprise MCP tunnel from one kind of error, because the connections of the running pods are cut ahead of any rollout check. The cause is an incorrect egress rule. Changes to the egress policy, like changes to every other `networkPolicy` value, apply at once to pods that are serving now. The safeguard is to check the edit in advance of deploying it.